**We bumped the `anthropic` crate from 0.1 to 0.2, assuming a minor version couldn't break anything. Was that a bad assumption?**

Yes, for now. The official Anthropic Rust SDK for the Claude API is in beta, and during the beta a minor release, 0.1 to 0.2 for instance, is allowed to change the interface. Treat such an upgrade as something that may require code changes.

To see what the version you installed offers, open its source on your own machine. After installation the crate sits under `~/.cargo/registry/src/`. Two things there are worth reading: `api.md`, a list of every method in the SDK, and the `examples/` directory, which contains complete programs you can compare your code against.